**Letting Claude search but never delete**

A publishing house connects Claude Desktop on 3P to its manuscript archive. Hana, who administers the setup, is happy for editors to have Claude search the archive. She doesn't want it deleting anything, and her current fix is a reminder in the staff handbook.

The archive is deployed as a managed MCP server, a connector that an administrator puts on users' devices. Its entry accepts an optional `toolPolicy`, in which each tool can be set to `allow`, `ask`, or `blocked`. Hana writes one row per tool name:

```json
{
  "name": "internal-search",
  "transport": "http",
  "url": "https://mcp.example.corp",
  "oauth": true,
  "toolPolicy": { "search": "allow", "delete_document": "blocked" }
}
```

Here `search` is allowed and `delete_document` is blocked. Setting tool permissions is an optional step when adding a server to Claude Desktop on 3P.